**Q: I run a small business on FreshBooks and I'm tired of exporting spreadsheets every time I want a number. Can Claude just look it up for me?**

Yes, that is the purpose of the FreshBooks connector, listed in the Claude marketplace at claude.com/marketplace/plugins/freshbooks. It lets you ask Claude about your business finances in plain language, and the answers are pulled directly from your FreshBooks account. The listing puts it as "Skip the spreadsheets and log-ins," meaning you ask a question in conversation instead of building a sheet or signing in to find the figure yourself. A typical question would be how profitable the business was last month. The connector only answers questions and does not change anything in the account.